**Maintenance guide for a manually provisioned MCP tunnel**

If you deployed an MCP tunnel for Claude Platform (research preview) with Docker Compose and skipped programmatic access, there is no `setup` service. Pick the procedure that matches your task.

**You're adding hosts.** Copy `mcp-tunnel/` to each VM, set `TUNNEL_TOKEN`, and run `docker compose up -d`. In this flow the token is the value you copied from the Claude Console, whereas programmatic installs use `$(sudo cat data/tunnel-token)`. Every replica can use the same token and certificates.

**You need a new tunnel token.** Open the tunnel detail page in the Console and click **Rotate token**. Then update the `TUNNEL_TOKEN` environment variable on each host and run:

```bash
docker compose up -d cloudflared
```

Be ready to update all hosts right away. The old token becomes invalid immediately, and a host whose cloudflared restarts through a crash or reboot before it has the new token can't reconnect.

**The server certificate is nearing expiry.** Keep your existing certificate authority (CA), because the one registered in the Console doesn't change. Create a signing request from the current key, sign it with that CA, and write the result over `data/tls.crt`. In a fresh shell, export `TUNNEL_DOMAIN` first:

```bash
export TUNNEL_DOMAIN=YOUR_TUNNEL_DOMAIN_HERE
openssl req -new -key data/tls.key -out /tmp/server.csr \
  -subj "/CN=${TUNNEL_DOMAIN}"
openssl x509 -req -in /tmp/server.csr \
  -CA data/ca.crt -CAkey data/ca.key -CAcreateserial \
  -out data/tls.crt -days 90 \
  -extfile data/tls.ext
```